Code that replaces its history with whatever a summarization request returned can end up storing an empty message. Claude's on-demand compaction (beta header `compact-2026-09-04`) answers 200 with nothing in `content` unless the call finished normally, produced text and invoked no tool. You can keep the existing history in that situation and try compacting after a later turn. Expect the attempt to be billed and to show up in `usage.iterations`, where usage is zero when a call couldn't be made. Before searching for the block, inspect `stop_reason`.